`BetaManagedAgentsAgentCustomToolUseEvent`, `BetaManagedAgentsAgentToolUseEvent` and `BetaManagedAgentsAgentMCPToolUseEvent` are the Anthropic TypeScript SDK types for the three tool-call events in Claude Managed Agents (beta): `agent.custom_tool_use`, `agent.tool_use` and `agent.mcp_tool_use`, in that order. They can be joined into one union:

```typescript
type ToolCall =
  | Anthropic.Beta.Sessions.BetaManagedAgentsAgentCustomToolUseEvent
  | Anthropic.Beta.Sessions.BetaManagedAgentsAgentToolUseEvent
  | Anthropic.Beta.Sessions.BetaManagedAgentsAgentMCPToolUseEvent;
```

Two more types sit beside them under `Anthropic.Beta.Sessions`. `BetaManagedAgentsEventParams` describes an event that the client sends, and `BetaManagedAgentsStreamSessionEvents` describes an event read from the stream.